**Allowing or blocking hosts for Claude Tag sessions**

An organization that wants to permit or forbid requests from Claude Tag sessions can set the rule on a Bundle, where it affects the sessions able to use that Bundle. Such a rule is a Bundle Domain. Claude's fetch tool, GitHub API requests and Git operations on GitHub fall outside it when the environment is Anthropic-hosted. A `GET` on the path below (List Bundle Domains) shows the allowed and blocked hosts, newest first by `created_at`, and a `POST` there is Create Bundle Domain in the beta organization API:

```
/v1/organizations/claude_tag/bundles/{bundle_id}/domains
```